**Field log: first afternoon with an EFS workspace whose bucket is outside `us-east-2`**

Tomás finished parts 1 and 2 of Enterprise Frontier Safeguards (EFS, beta) setup on Claude Platform on AWS and kept notes during part 3, the check. His S3 bucket is new, no other workspace writes to it, and he selected it under both storage settings.

**14:00** Sent a handful of test prompts with nothing sensitive in them. Production traffic stays where it is.

**Later** Refreshed the bucket chosen under **Sealed Safety Data storage**, watching the prefixes `slab/` and `safeguards-data/slab/`. Objects only land there after the bucket selection takes effect.

**14:52** First new object. The 10-minute wait starts here rather than at 14:00, so 15:02 is the earliest moment for real traffic. The object counts as evidence because the bucket is unshared. Had another workspace been sending data to it, I would have needed to ask the Anthropic account team.

**14:55** Second half of the check: Claude Console, Workspaces page, this workspace. **Cases, transcripts** under **Data retention** shows the bucket I picked under **Safety Case and Transcript storage**.

**14:58** Looked at who has reached the bucket. Opened CloudTrail **Event history** in `us-east-2`, which is the right region even though the bucket sits elsewhere. All `AssumeRole` calls into the roles from setup come from `804820989669`, the Anthropic account in the Claude Console's setup file.

**15:00** This workspace has no customer-managed key. With one, calls from outside our team should show `userIdentity.invokedBy` `aws-external-anthropic.amazonaws.com`. An unknown caller on bucket or key goes to the account team.

**15:02** Cleared for real traffic.